TAG-SETUP.md in Anthropic's On-Call Kit lists five Claude Tag setup steps that only an Owner of the Claude organization can perform:

1. Pair the Slack workspace with the Claude organization.
2. Create Claude Tag's identity and access bundle (its own service-account credentials).
3. Attach connections.
4. Scope the bundle to the on-call channel, and to the workspace if desired.
5. Fund the usage balance and set a spend limit for the pilot.